**Q: Which kinds of workloads should I watch for serial tool calls on Claude Fable 5.1? We run a document fetcher and a computer-use agent.**

Watch the computer-use agent. Parallel tool calls, meaning several calls issued in one response, are the usual behavior of Claude Fable 5.1 when the request spells out multiple things to fetch. A document fetcher whose requests name each item falls in that group.

The exception is coding and computer-use loops: custom coding agents, bash-and-editor harnesses, and computer use. In those loops the next independent calls often follow from the task without anyone listing them, and Claude Fable 5.1 might then make one call, wait for the result, and make the next call on the following turn. The dividing line is whether the calls were explicitly requested or only implied.